Refusal detection in Claude Managed Agents (beta) is a logical OR across two fields of the `session.status_idle` event. A turn counts as refused, meaning that a safety classifier stopped it, if `stop_details.type` is `"refusal"` or if `stop_reason.type` is `"refusal"`. One match is enough. In this Python function, `event` is that event parsed into a dict:

```python
def was_refused(event: dict) -> bool:
    details = event.get("stop_details") or {}
    reason = event.get("stop_reason") or {}
    return details.get("type") == "refusal" or reason.get("type") == "refusal"
```

The `or {}` guard matters because `stop_details` can be `null`.